**`Rejected (see disabledMcpjsonServers in settings)` status**

`Rejected (see disabledMcpjsonServers in settings)` marks an MCP (Model Context Protocol) server from a project's `.mcp.json` that a `disabledMcpjsonServers` settings entry rejects. Claude Code prints it from `claude mcp get <name>`, though not from `claude mcp list`. If the rejection came from your own answer to the approval prompt, run this from the project folder:

```bash
claude mcp reset-project-choices
```

That command resets both your approvals and your rejections of the project's servers. Afterward, run `claude` in the same folder and approve the server.